`vaults.get` is the IAM permission that gives `roles/claude.viewer` access to the credentials in a vault on Claude Models on Google Cloud (Anthropic managed). It authorizes listing them with `GET /v1/vaults/{vault_id}/credentials` and reading one with `GET /v1/vaults/{vault_id}/credentials/{credential_id}`. The responses leave out the secrets themselves, because the service never returns the secret fields of a credential.